*Reviewing a coworker's PR for our Claude Opus 5.5 replay test. It deletes `tools` from each saved request "so nothing executes." Should I approve?*

Request changes. Claude Opus 5.5 has preserved thinking: each thinking block's `signature` records the `system` prompt, the set of `tools` and the earlier messages, and the Claude API requires a match when the block is sent back. Since the tool set belongs to that compared prefix, removing even one tool turns every replayed Messages request into a `tool_set_changed` break, and the test ends up reporting damage that the PR itself caused.

Ask your coworker to leave the `tools` array exactly as captured and set `tool_choice` to `none`. That parameter sits outside the compared prefix, so it blocks tool calls without disturbing the check.